**Is there a design template for MCP App listing screenshots, or do I start from a blank canvas?**

There is one. A carousel template is available in the Anthropic MCP Apps Figma community file:

https://www.figma.com/community/file/1597641111449594397/mcp-apps-for-claude

It's for the screenshot carousel that an MCP App (a remote MCP server that surfaces interactive UI) shows in its Claude Connectors Directory listing. Your exported images have to meet the directory's specifications: 3–5 PNG files, at least 1000px wide, any aspect ratio, cropped to the app response with no prompt in the image. The prompt text for each screenshot is supplied separately.